**Q: Is there a special call for reading skill files over MCP? And once I've fetched `SKILL.md`, the skill is on, correct?**

Neither is the case under SEP-2640, the MCP Skills Extension (created 2026-04-23). Skill files are read with the standard `resources/read` method, and no skill-specific read semantics are defined. That method is transport: it returns bytes to whoever asked, so reading a `SKILL.md` does not by itself activate the skill.

Activation happens only through the host's own skill-loading path. That path verifies the content against the skill's entry (the record that `skills/list` or `skills/get` returns), applies any required user approval, and opens the window in which the host is acting on the skill. The window runs from loading `SKILL.md` into the model's context until, at the earliest, it leaves context.